While testing her Claude Code slash command, a backend developer named Farah picks two database engines at once and realizes that the prompt should never have allowed it. The cause is the `multiSelect` setting of AskUserQuestion, the tool commands use to ask the user questions; `true` lets the user choose several options. The interactive-commands reference in the plugin-dev command-development skill (anthropics/claude-plugins-official) says multi-select is right when the user might want any combination:

```markdown
Question: "Which features do you want to enable?"
multiSelect: true
Options:
  - Logging
  - Metrics
  - Alerts
  - Backups
```

It is wrong when only one choice can apply. The reference's bad example is Farah's case:

```markdown
Question: "Which database engine?"
multiSelect: true  // ❌ Should be single-select
```

Because only one database engine can be used, she sets `multiSelect: false` on that question and leaves it `true` for the features question.